Every time an episode is uploaded, a podcast studio runs a short Java program that turns the transcript into show notes with Claude and then exits. The developer wants tracing set up once for the whole program and asks which steps go in which order.

With the Anthropic Java SDK, global OpenTelemetry tracing follows four steps. First, register the tracer provider (the object that produces spans, the records of traced work) globally, along with a propagator, because OpenTelemetry for Java built in code registers none. Second, create the client. Third, make the calls. Last, close the provider.

```java
var tracerProvider = SdkTracerProvider.builder()
    .addSpanProcessor(SimpleSpanProcessor.create(LoggingSpanExporter.create()))
    .build();
OpenTelemetrySdk.builder()
    .setTracerProvider(tracerProvider)
    .setPropagators(ContextPropagators.create(W3CTraceContextPropagator.getInstance()))
    .buildAndRegisterGlobal();

var client = AnthropicOkHttpClient.fromEnv();
// ... generate the show notes ...
tracerProvider.close();
```

The provider shown prints each span to the console, and registration comes before the first call that should be traced.